**Routing MCP Tunnels traffic to an HTTPS upstream**

Pointing a gateway route at an `https://` address in MCP Tunnels, a private beta feature, calls for a source of trust for the upstream's certificate. Neither option is active by default: no CA bundle is configured, and the system CA bundle is not trusted. Set one or both. A custom bundle goes in `upstream.tls.ca_file`, while trust in the system bundle is switched on with `upstream.tls.include_system_cas`.

```yaml
routes:
  docs: https://docs-mcp.internal:8080
upstream:
  tls:
    include_system_cas: true
```